Two days before a planning meeting, the founder of a scheduling app for dental clinics wonders whether he must write a multi-page character sketch of his ideal buyer before a campaign can start.

He does not, if he follows the campaign-plan skill in Anthropic's marketing plugin, part of the knowledge-work-plugins repository. For campaign planning, the skill directs Claude to create a brief audience profile, not a full persona, using this template:

> "[Role] at [company type] who is struggling with [pain point] and looking for [desired outcome]. They typically discover solutions through [channels] and care most about [priorities]."

The six brackets cover who the buyer is, where they work, what hurts, what they want, how they find solutions and what matters most to them. He can run `/campaign-plan` and describe his target audience, which is one of the inputs the skill gathers.